On her Linux workstation, site reliability engineer Ana asked Claude Code to stop a stuck development server. The process list came back without it, and `kill` couldn't reach it. The week before, she had set `CLAUDE_CODE_SUBPROCESS_ENV_SCRUB=1` to strip credentials from subprocesses.

The two are connected. On Linux, the subprocess environment scrub also places Bash subprocesses in an isolated PID namespace, which prevents them from reading host process environments through `/proc`. The side effect is that `ps`, `pgrep` and `kill` can neither see nor signal host processes. Ana can stop the server from her own terminal.

She should know about one more interaction. On Linux and WSL2, the scrub can also switch off the sandbox's list of credentials hidden by default, so anyone relying on the Claude Code sandbox should account for that before enabling it.